**Before and after: everyday behavior in Claude Code 2.1.316 and 2.1.317**

Several changes in these two releases alter what a person sees during an ordinary session. In the comparison below, an MCP server is an external server connected to Claude Code, and SendMessage and Read are Claude Code tools.

| Situation | Earlier | After the change | Version |
|---|---|---|---|
| An MCP server asks for a form in a cloud session | The request was canceled without the user seeing it | A form card lets the user fill it in or decline | 2.1.316 |
| An MCP server asks the user to visit a link in a cloud session | The request went unseen | A link card lets the user open or decline it | 2.1.317 |
| Read is called again on an unchanged file | A "file unchanged since your last Read" stub came back | The file's content is returned | 2.1.317 |
| SendMessage targets a running background agent | The message arrived later | The agent's running command moves to the background without being stopped, so the message arrives earlier | 2.1.317 |

Three more 2.1.317 changes concern prompts and hints. The "Resume this session with" hint at exit now repeats the launch flags, for example `--chrome --debug`, ahead of `--resume`. Claude Code asks first when a web or shell tool call would send the account email address to the network. And `/schedule` shows a warning, with removal instructions, if a new cloud scheduled task receives connectors the user never asked for.